**Why a shell command row isn't restarted after a crash**

Restarting a row that runs a shell command would execute the command a second time, so Claude Code never does it from `Enter` in agent view (research preview) or from `claude attach`; both tell you the command isn't run again. Other background sessions whose terminal has died or hung get an explanation and a restart offer, and accepting picks up the saved conversation. The piece that failed in these cases is the session's host process, which the supervisor runs separately for every background session's terminal.